If something you defined in your PowerShell profile is missing when Claude runs a PowerShell command in Claude Code, the cause is a known preview limitation: profiles aren't loaded. Windows users have a second limitation to plan around, since sandboxing isn't supported there. Both restrictions apply to the PowerShell tool, the built-in Claude Code tool for native PowerShell commands, while it remains in preview.